**Web, Mac, and iOS support for stored sign-ins**

On web, Mac, and iOS, the cloud browser (beta) can use a previously stored login to sign a user in to a site during a browser task. Two products are named for this: Claude and Claude Duet. Anthropic gave this list of platforms and products on Dec 18, 2026, when it announced the beta feature called saved logins for Claude's browser tasks.